**A teammate changed one of our federation issuers and nobody remembers who or when. Does the list response record that?**

The example response of the Claude API's List Federation Issuers endpoint (`GET /v1/organizations/federation_issuers`) shows three pairs of fields on an issuer, each a timestamp plus an actor ID: `created_at` and `created_by_actor_id`, `updated_at` and `updated_by_actor_id`, and `archived_at` and `archived_by_actor_id`. For an edit, check `updated_at` and `updated_by_actor_id`.

If the issuer was archived, add `include_archived=true` to the request, because archived issuers are excluded by default. The call needs an OAuth access token with the `org:admin` scope, and an Admin API key is not accepted.